**Need a Python example of a loop that keeps calling Claude on Bedrock until it stops asking for tools.**

This version relies on helpers that you write yourself:

```python
def run_conversation(messages):
    while True:
        result = chat(messages, tools=[get_current_datetime_schema])

        add_assistant_message(messages, result["parts"])
        print(result["text"])

        if result["stop_reason"] != "tool_use":
            break

        tool_result_parts = run_tools(result["parts"])
        add_user_message(messages, tool_result_parts)

    return messages
```

`chat` calls Claude on Amazon Bedrock and returns a dictionary with `"parts"`, `"stop_reason"` (taken from `response["stopReason"]`) and `"text"`. `add_assistant_message` and `add_user_message` append to the history, `run_tools` executes the tools requested in the parts, and `get_current_datetime_schema` describes a datetime tool. Any stop reason other than `"tool_use"` breaks the loop, and the function returns the complete message list.